**`DocumentDeleteResponse` in the Claude Compliance API**

`DocumentDeleteResponse` is the object the Claude Compliance API returns when a project document is deleted. Two of its fields report the outcome:

```
type: "claude_project_document_deleted"
claude_project_document_id: string
```

The `type` field is a constant string confirming deletion, and its value is always `"claude_project_document_deleted"`. The `claude_project_document_id` field holds the ID of the project document that was deleted.